**Output of the async tools tutorial program varies**

The async tools tutorial program, a Python client for Claude Managed Agents (beta), always sends the same two requests: deploy `main` to staging, then draft the release note while the deploy runs. What it prints in response is not fixed. The messages from its agent, which uses `claude-opus-5-6`, are worded differently from one run to the next, and they can appear in a different order as well.